Tomás prototyped a Claude-based code review helper on his laptop, with the GitHub tools running right beside his application. His team now wants the tools hosted on another machine, and he worries that the whole conversation between the two parts must be redesigned.

He built the helper on MCP, which is transport agnostic. That means the MCP client, the bridge inside his server, and the MCP server, which provides the tools, can talk using different communication methods. His prototype used standard input/output, and the hosted version can use HTTP or WebSockets. The message types are standardized, so the client still sends ListToolsRequest to discover tools and CallToolRequest to run one, and still receives ListToolsResult and CallToolResult. Those standardized messages keep the components working together whatever transport carries them.